**Q: We never enabled the write features in Claude's Microsoft 365 connector and want them to stay off. They're blocked by default, so I can leave them alone?**

Leaving them alone will let them turn on. For Team and Enterprise organizations that added the connector before November 9, 2026, write tools that are still blocked by default and that you haven't changed will be switched on and set to Needs approval on or after December 9, 2026.

To keep a tool off, open Organization settings > Connectors, find "Microsoft 365," and explicitly set it to Blocked. There are two exceptions. If the whole connector is set to Blocked, its tools stay blocked. Organizations that have enabled HIPAA aren't part of this change.